**Is there a Claude plugin that helps with pricing on Etsy? I never know what I actually take home from a sale.**

Yes. Product Pricing for Etsy is a plugin listed in the Claude marketplace for people who sell on Etsy. According to its listing, it shows three things: every Etsy fee that applies in the seller's country, the amount left for the seller, and the price needed to reach the profit the seller wants. The second of those is the take-home figure you are asking about. The third works in the opposite direction, starting from a profit goal and arriving at a price. The listing page has an "Add to Claude" link.